Users of Mei's travel-planning app wait too long for answers. When someone asks about weather, flights and hotels for one trip, Claude fetches each piece one after another, and the delay adds up.

The technique she should study is parallel tool calling, which the Claude Academy course "Tool use with the Messages API" presents as a way to reduce latency, meaning the time a user spends waiting for a response. The lesson is named "Parallel tool calling: Cut the latency". It sits in the course group "Parallel and streamed tool calls", alongside "Streaming tool calls: No more frozen spinners". Mei finds it by opening the course at academy.claude.com and choosing the first lesson in that group.